Memory and a look through the client list is how a solo lawyer typically checks for conflicts, according to Anthropic's litigation-legal plugin, and the plugin accepts such an informal method as fine. When a solo user describes their approach during setup, Claude's instruction is to record it as it stands. This guidance appears in the conflicts clearance question on the solo path of the `/cold-start-interview` skill in the claude-for-legal repository.